**Q: A colleague told me that the HIPAA configuration rules out Claude Code cloud sessions completely. True?**

Only in part. With the HIPAA configuration applied to your organization, you can't use `/web-setup`, the terminal command that connects GitHub by sending your local `gh` CLI token to your Claude account. Cloud sessions themselves, meaning Claude Code sessions that run on cloud infrastructure, can still be made available: an Owner can turn them on once the unified HIPAA configuration is applied. Ask an Owner two things: whether the unified HIPAA configuration is applied, and whether cloud sessions are turned on.